No Google accounts, no command-line tools

The sales staff at an insurance broker sign in with Ping and have never had Google accounts. Their administrator, Kofi, needs them on Claude Desktop on 3P with Google Cloud's Agent Platform (formerly Vertex AI). His draft plan involves installing `gcloud` and a small token script on each laptop.

In-app Workforce Identity sign-in removes that plan. It needs no per-device preparation, and users need no `gcloud` CLI, helper script, or Google identity. They sign in with their corporate identity inside the app.

Kofi's first step is in Google Cloud. He creates a workforce pool with an OIDC provider that points at the organization's identity provider. He then grants the pool's principals the **Vertex AI User** role on the project so they can call the model. Registering an OAuth client in the identity provider and distributing the managed configuration come afterward.